# Worked Example: A Streaming Language Tutor in Go

A command-line tutor for French learners should follow fixed teaching instructions and display its explanation as the text arrives. The Anthropic Go SDK handles the first need with a system prompt and the second with streaming from the Claude API.

```go
client := anthropic.NewClient()

stream := client.Messages.NewStreaming(context.TODO(), anthropic.MessageNewParams{
	Model:     anthropic.ModelClaudeOpus5_6,
	MaxTokens: 1024,
	System: []anthropic.TextBlockParam{
		{Text: "You teach French to beginners. Give one example per rule."},
	},
	Messages: []anthropic.MessageParam{
		anthropic.NewUserMessage(anthropic.NewTextBlock("When do I use 'du'?")),
	},
})

message := anthropic.Message{}
for stream.Next() {
	event := stream.Current()
	if err := message.Accumulate(event); err != nil {
		panic(err)
	}

	switch eventVariant := event.AsAny().(type) {
	case anthropic.ContentBlockDeltaEvent:
		switch deltaVariant := eventVariant.Delta.AsAny().(type) {
		case anthropic.TextDelta:
			print(deltaVariant.Text)
		}
	}
}
if stream.Err() != nil {
	panic(stream.Err())
}
```

The teaching rules sit in `System`, a slice of `anthropic.TextBlockParam` values placed next to `Messages` in the parameters. The learner's question stays in `Messages`.

Inside the loop, each event does two jobs. `message.Accumulate(event)` folds it into the initially empty `anthropic.Message`, building up the complete reply, and it returns an error that the code checks. The same event is then inspected for printable text.

That inspection calls `AsAny()` twice. The method returns the concrete variant behind a value so that a type switch can match it. The first call identifies an `anthropic.ContentBlockDeltaEvent`, and the second, on its `Delta`, identifies an `anthropic.TextDelta` whose `Text` field holds the new fragment. Once the loop ends, `AsAny()` also resolves the blocks of `message.Content` to types such as `anthropic.TextBlock`.

The final `stream.Err()` test belongs after the loop and catches an error from the stream itself.